The lab technicians at Priya's institute are good at chemistry and have no wish to study how to phrase requests for an AI model. Priya, who maintains the lab's Model Context Protocol (MCP) server, had considered running a training afternoon on writing better instructions for Claude.

MCP prompts move that work to her side. A prompt is a pre-built instruction template defined on the server. As the server's author, Priya can take the time to craft a prompt, test it and evaluate it until it works consistently across different scenarios, such as short notes and long write-ups. The technicians then pick the finished prompt from their client application and get the benefit of her expertise. None of them has to become a prompt engineering expert to get good output.